**Limiting which MCP servers run in Claude Code: allowlist, not denylist**

Keeping unwanted MCP servers out of Claude Code calls for naming the servers that are permitted. Local servers are listed by their launch command with `serverCommand`, remote servers by address with `serverUrl`, all under `allowedMcpServers` in a managed settings source, alongside `allowManagedMcpServersOnly: true` so that allowlists outside managed settings don't count. Blocking by command doesn't achieve this, since a change in how the server is launched lets it load anyway. A `serverCommand` entry in `deniedMcpServers` stops only the precise command written in it.